A command-line tool might print a short notice when it is rate limited and exit with an error for anything else. With the beta Anthropic Rust SDK, it matches on the result of `client.messages().create(params).await` instead of applying `?`. The arm `Err(error) => return Err(error.into())` forwards the general failures. Placed above it, `Err(CallError::Api(error)) if error.kind() == ApiErrorKind::RateLimit` catches the rate limit. Here `CallError` is the type of a failed call, and `CallError::Api` is the variant for errors that the Claude API returned.